**Is Desktop Commander a standalone app, or something I add to Claude?**

Desktop Commander is a plugin, listed in the Claude plugin marketplace on claude.com. Its listing describes it as an MCP server that handles three areas of work: terminal commands, process management, and file operations. The page for it sits at claude.com/marketplace/plugins/desktop-commander, where the description opens with the words "MCP server for terminal commands, process management, and file operations." The same marketplace page has an install option and a link for viewing the plugin's source.